An admin at a university lab has attached one profile to @Claude for the whole organization and a second to the genomics group's Slack channel. A postdoc asks whether the channel's profile now pushes the organization's aside. It does not. In the config-guide skill of Anthropic's claude-tag-troubleshoot plugin, identity profiles, which are bound to scopes, are resolved separately from the other configuration fields, as an additive union. Every identity profile bound to any scope in the chain applies. That chain runs from the channel agent scope (an overlay for one channel) through the workspace agent scope to the org-level agent. In the genomics channel, the organization's profile and the channel's profile both apply, along with any profile bound to the workspace in between.